Claude Opus 4.7 spawns fewer subagents by default than Opus 4.6, according to Anthropic, and tends to be more judicious about delegating work to them. Users who benefit from parallel subagents are advised to spell that out. Anthropic's April 16, 2026 article gives this example prompt:

```
Do not spawn a subagent for work you can complete directly in a single response (e.g., refactoring a function you can already see). Spawn multiple subagents in the same turn when fanning out across items or reading multiple files.
```